# How to Add a Thinking Switch to a Claude Agent Without Breaking the Turn

Suppose your chat product, built on the Claude API, lets users change the `thinking` setting while an agent is calling tools. These steps apply the change safely.

1. **Track the turn, not the request.** All requests in a tool loop belong to one assistant turn. Sending tool results in a user message extends it, and it ends when Claude gives its full response.

2. **Fix the setting when the turn opens.** One turn uses one thinking setting, so store the value and reuse it for each request in the loop.

3. **Queue the user's change.** Apply it on the next turn. A change made between a tool call and its result raises no error, which makes it easy to miss. The API handles that request with thinking off, can strip thinking blocks that would make the turn invalid, and cached messages miss.

4. **Label the options accurately.** If the switch offers `"between_tools"` and `"disabled"`, explain the difference. The type `"between_tools"` produces no reasoning before the first call or after a result, though progress updates with text come back after a result. The type `"disabled"` produces no thinking at either point.

5. **Check the response to see what happened.** The presence of `thinking` blocks confirms that Claude thought.

6. **Don't read every absence as a fault.** Claude judges the need for thinking separately on each request, so any of them can lack a block. Most reasoning typically lands in the first request after the user's input. A request that only handles tool results can skip thinking whatever the effort level, `xhigh` and `max` included.